**New to Claude Tag. How do I teach it our brand wording rules in Slack?**

Mention @Claude in the channel, start with "remember for this channel", and state the rules. That phrase saves them to channel memory, the information Claude Tag retains for that Slack channel. Here is an example that covers capitalization and terminology:

```text
@Claude remember for this channel: headlines use sentence case, "sign up" is the verb and "signup" is the noun, and the product is never called a platform.
```

Later drafts in the channel follow those rules. Brief entries like this one work best, as long entries crowd out other saved items; a complete style guide should be linked in the channel or stored in a connected tool Claude can read.